**Managed Agents: GA yet? Which header, which platforms?**

Claude Managed Agents is not generally available; its status is beta. The beta header for it is:

```
managed-agents-2026-04-01
```

Four platforms offer it, and it is in beta on every one of them: the Claude API, Amazon Bedrock, Claude Platform on AWS, and Claude Models on Google Cloud (Anthropic managed). Note that Amazon Bedrock and Claude Platform on AWS are separate entries in that list. On Amazon Bedrock, AWS operates the service, whereas Anthropic operates it on Claude Platform on AWS and on Claude Models on Google Cloud (Anthropic managed).